The kind of request decides which list an origin belongs in when an MCP App declares its external origins to Claude, which blocks them by default. A host that serves the app's fonts, images, media, styles, scripts, or web workers goes in `resourceDomains`. A server that the app talks to over a WebSocket, through `XMLHttpRequest`, or with a `fetch` call goes in `connectDomains`. Both lists sit inside the `ui://` resource's `_meta.ui.csp` object.